An appliance-rental startup copied an open-source agent loop, and long customer chats cost far more than short ones because the entire history goes out at full price each turn.

Prompt caching on the Claude API addresses this. The public tau2-bench harness ships with the same habit, sending the whole conversation uncached on every turn. The Claude API skill's `cost-optimize` command produced a setup with two cache breakpoints: one on the system prompt and one on the latest message. With only those toggled, Claude Sonnet 5 at default effort went from $0.223 to $0.062 USD per retail task on September 8, 2026, a 72% saving.

The pass rate went from 79.2% to 76.0%, and every cached run scored at or below every uncached run. Identical cached runs ranged from 85 to 93 of 114, though, so the gap of under 4 tasks is too small to measure at that sample size.